The MCP toolset in the Managed Agents manifest of the commerce-agents shopping agent, from Anthropic's GitHub repository, is deny-by-default. If the storefront MCP server adds a tool, that tool stays unusable until the manifest enables it. Among enabled tools, reads run without confirmation, while writes pause the session under the `always_ask` policy. Whichever policy the manifest sets, the MCP server enforces provenance and caps.